**A 503 from the remote session list: is one bad session skipped?**

*I assumed that if the Compliance API had trouble with one session's tags, it would just return that session without them. My Claude Enterprise export got a 503 for a whole page. Is that expected?*

It can be. The remote session endpoints, `GET /v1/compliance/apps/sessions/remote` and `GET /v1/compliance/apps/sessions/remote/{session_id}/messages`, return each session's user-set tags in a `tags` object. When the API fails to read the tags of a single session, it doesn't skip that session or hand back a partial page. The entire request fails with a 503 error.

The right response is to send the request again with backoff, meaning you wait longer between successive attempts. Build that retry into the code that calls either endpoint.